"Never inferred, never stale" is how one Claude marketplace listing characterizes the answers a user gets when asking about AI agent activity on their endpoints, and it claims that every answer comes from the user's real data. The plugin behind that claim is Origin, which the listing says links Claude to live endpoint telemetry.